Some improvements and regressions show up only in long multi-turn or agentic settings, and a single-turn question-answering eval misses them. Single-step reasoning quality, for its part, cannot be isolated by an agentic eval. Because each format has such a blind spot, an auditor should confirm that an eval's form of interaction matches the intended use case. The audit checklist in the eval-audit-and-sweep skill (Anthropic's cwc-workshops repository, `references/audit.md`) calls this property the "shape" of the interaction and includes it among its task-design checks.